**Loading an agent's system prompt from a file with `ant`**

To create a Managed Agents (beta) agent whose system prompt comes from a file, set `system` in a YAML heredoc and keep the other fields as flags:

```sh
ant beta:agents create --name "Researcher" --model '{id: claude-sonnet-5-6}' <<'YAML'
system: "@./prompts/researcher.txt"
YAML
```

The flag alternative fails quietly: `--system` on `beta:agents` would transmit the path string itself. `--content` on `beta:memory-stores:memories` behaves the same way and has the same remedy, a stdin body. In Anthropic's `ant` CLI, simple scalar flags can't be counted on to expand `@path`.